A chemistry tutoring app runs on Claude Fable 5. Now and then a student's question comes back with no answer, and the app shows an empty chat bubble. The developer has been guessing at these cases by checking whether the reply text is unusually short.

The Messages API marks declined requests explicitly. Claude Fable 5 runs safety classifiers, which are automated checks that can decline a request. They run on the incoming request and also during response generation. When a classifier declines, the response carries this stop reason:

```json
"stop_reason": "refusal"
```

Checking `stop_reason` lets the app recognize a refusal directly and show the student a clear message. Because the classifiers on Claude Fable 5 work during generation as well as on the request, the app should read `stop_reason` on each response, including ones where output has already begun.